GitHub hands an identity token only to jobs that explicitly request one, so a workflow calling Claude through Workload Identity Federation (WIF) declares `id-token: write`, along with `contents: read`. It then requests a JWT whose audience is `https://api.anthropic.com` and saves it where the Anthropic SDK will look, all before the application script starts. A `curl` call piped through `jq -r .value` into `$ANTHROPIC_IDENTITY_TOKEN_FILE` does this. The excerpt omits the job's `env` block, which sets the federation variables:

```yaml
permissions:
  id-token: write
  contents: read

jobs:
  call-claude:
    runs-on: ubuntu-latest
    steps:
      - uses: actions/checkout@v5
      - name: Fetch GitHub OIDC token
        run: |
          curl -sS -H "Authorization: Bearer $ACTIONS_ID_TOKEN_REQUEST_TOKEN" \
            "$ACTIONS_ID_TOKEN_REQUEST_URL&audience=https://api.anthropic.com" \
            | jq -r .value > "$ANTHROPIC_IDENTITY_TOKEN_FILE"
      - name: Run your script
        run: |
          pip install anthropic
          python your_script.py
```